**Q: What does Claude pull together when I ask "how's my team doing?" with the Common Room manager-report skill?**

That question produces the team snapshot. The manager-report skill in the partner-built Common Room plugin starts with context: `actions` by `["rep","week"]` over the last 8 weeks, including the current partial week. It shows who is new, dormant, bursty or collapsing, and Claude is told to read it before flagging anyone. Next come `contactsResearched`, `recordsActioned`, `tasksMarkedDone` and `tasksDisqualified` by `["rep"]`, then sequence sends per rep. Open tasks come from `tasksOpen` with `time.asOf` set to today and again to a week ago. The per-rep metrics and sequence sends are also pulled for the previous period to fill a change column. The output is one table with reps in alphabetical order, followed by two or three sentences about the team.